**`BetaRefusalFallbackMiddleware` and `"speed": None` in Python**

`BetaRefusalFallbackMiddleware`, from the Anthropic Python SDK, resends a refused request to the models in its list. Below, a fast mode call to Claude Opus 5.5 falls back to Claude Opus 4.8. `None` drops `speed` from the retry, so that attempt runs at standard speed. `response.model` identifies the model that served the request.

```python
from anthropic import Anthropic, BetaRefusalFallbackMiddleware

client = Anthropic(
    middleware=[
        BetaRefusalFallbackMiddleware([{"model": "claude-opus-4-8", "speed": None}]),
    ],
)

response = client.beta.messages.create(
    model="claude-opus-5-5",
    max_tokens=1024,
    speed="fast",
    messages=[{"role": "user", "content": "Explain how SQL injection is prevented."}],
)
print("Served by", response.model)
```